**Sandboxed Bazel on macOS in Claude Code**

Bazel, the build tool, has a side effect when Claude runs it inside Claude Code's macOS sandbox. The Bazel server that Claude starts there keeps the user's own builds offline if it is left running. Claude Code 2.1.359, released January 5, 2027, improved this case by telling Claude to shut down the server it starts.